A bakery's wholesale assistant has a function that returns a Python dictionary such as `{"order_id": "ord_7", "status": "confirmed"}`. Claude asked for that function to run, it succeeded, and the developer now has to hand the outcome back in a form tied to the request.

The Claude API takes it as a `tool_result` block. For a successful call, the Python pattern has three keys:

```python
import json

result = run_tool(block.name, block.input)
tool_result = {
    "type": "tool_result",
    "tool_use_id": block.id,
    "content": json.dumps(result),
}
```

Here `block` is the `tool_use` block being answered, the part of Claude's response that names the tool and its input, and `run_tool` is the bakery's own dispatcher. `block.id` links the result to the call, and `json.dumps` turns the dictionary into a string for `content`. The block goes into a `user` message on the next request. A failed call would add `"is_error": True` and carry the error text.